**Nobody remembers what certificate we gave our MCP tunnel**

*The engineer who deployed our Claude Enterprise MCP tunnel has left. I've got the config files. Can they tell me where the CA came from?*

They can. Look in the Helm values, or at the flags on the Docker Compose `setup` service:

| What was supplied | Helm values | Compose `setup` service |
| --- | --- | --- |
| No certificate (setup created the CA) | Neither `caSecret` nor `serverCertSecret` | `--register-ca` |
| A CA and its key | `caSecret` | `--ca-dir` |
| A server certificate | `serverCertSecret` | No such flag |

The matching row tells you which certificate authority (CA) replacement procedure to follow. If the tunnel was installed with `kubectl apply` or Kustomize, it belongs in the last row.